Getting a second look at a rejected Sign in with Claude OAuth app (beta) goes through Anthropic support: contact them and ask for another review. In the meantime, your test users are the only people who can sign in. An app that passes review is open to any Claude user and reads **Active**. The status of an app that didn't pass is **Not approved**.